A travel-booking startup has a Java back end that holds AWS credentials and a helper tool that only understands bearer tokens. One developer has started sketching home-made code to turn the credentials into something the tool can send to Claude.

That code already exists. For Claude Platform on AWS, AWS publishes token-generator libraries that produce short-term API keys in three languages:

- JavaScript: GitHub repository `aws/token-generator-for-aws-external-anthropic-js`
- Python: `aws/token-generator-for-aws-external-anthropic-python`
- Java: `aws/token-generator-for-aws-external-anthropic-java`

Each library reads AWS credentials through the standard provider chain and returns a time-limited token. The caller sends that token in the header `Authorization: Bearer <token>`.

The startup adds the Java library to its back end, generates a token there, and hands it to the helper tool. Installation steps and full configuration options are in each repository's README.